`principal` takes one of three values on an API key in Claude Admin API responses, depending on the key type. The field gives the identity that the key acts as. A personal key points to a user:

```json
{"type": "user_actor", "user_id": "user_..."}
```

A service account key points to a service account, which is a non-human identity:

```json
{"type": "service_account_actor", "service_account_id": "svac_..."}
```

For a workspace key, `principal` is `null`.